**Q: I've shipped plenty of third-party widgets, and my habit is to confirm the page's security policy before I touch application code. Does that order hold for a misbehaving Zoom Virtual Agent embed?**

It does. The `virtual-agent/web` skill, part of the partner-built Zoom plugin in Anthropic's knowledge-work-plugins repository, makes that order one of its hard guardrails for Zoom Virtual Agent web embeds. Its wording is: "Keep CSP and script host policy validated before debugging business logic."

CSP stands for Content Security Policy. The skill names two things to validate first, the CSP and the script host policy, and places business logic debugging after both. CSP-safe deployment is also one of the uses listed in the skill's description, and the skill links to a troubleshooting page at `troubleshooting/common-issues.md`.